**How AI training leads to hallucinations on obscure topics**

AI assistants like Claude learn by reading huge amounts of text from the internet. They become good at figuring out which words or ideas typically come next, somewhat like a phone suggesting the next word during typing. This works well most of the time. On an obscure topic, such as specific papers by a relatively unknown researcher, there isn't enough information to draw from. The AI tries to be helpful and takes a guess, and sometimes the guess is wrong. A made-up answer of this kind is called a hallucination.